An event producer has commissioned a Zoom App that rearranges how video looks during talks, and he asks whether it could do the same from Team Chat or during a phone call.

According to the Zoom Apps SDK reference in the partner-built Zoom plugin, found in Anthropic's knowledge-work-plugins repository, that depends on the running context, the surface in the Zoom client where the app is loaded. Layers APIs, tied to the contexts where an app takes over video rendering, are available in `inMeeting` (meeting sidebar), `inWebinar` (webinar sidebar) and `inImmersive` (Layers full-screen). In `inCamera`, the camera mode, they are camera only. They are unavailable in `inMainClient`, `inCollaborate`, `inPhone` and `inChat`.

So the answer for Team Chat and Zoom Phone is no. His developer can check the `runningContext` value returned by `zoomSdk.config()` and offer the video features only where Layers APIs exist.